**"Add Cell to Chat" and "Add to Chat" in the Claude Code VS Code extension**

"Add Cell to Chat" is a notebook cell menu item that arrived in the VS Code extension with Claude Code 2.1.331. It attaches a cell together with its outputs or its error. "Add to Chat" was added to the right-click menu of changed files in the Source Control view. The release also reordered the @ file menu: files of open editor tabs come first, with the most recently used at the top.